Tidio's support team reached a 71% automation rate across all channels using Claude-powered automation, and CTO Marcin Gwizdała said the result did not lead to staff cuts. "We didn't reduce our workforce. Our support agents now have more ambitious tasks than answering for the 341st time why someone cannot log in," he said in Anthropic's customer story about the e-commerce customer service company.